**The RFC 8707 `resource` parameter in Claude connectors**

`resource` is the RFC 8707 parameter that Claude includes on both authorization requests and token requests for an MCP (Model Context Protocol) connector. Claude sets it to the canonical form of the MCP server URL, keeping any path component. A URL in canonical form has these properties:

- lowercase scheme and host
- no trailing slash
- no fragment
- no default port